A builder weighing a workflow against an agent for a Claude project can take a Claude Academy lesson titled "Workflows vs agents". The lessons before it deal with parallelization, chaining and routing workflows, with agents and tools, and with environment inspection. Together they make up the "Agents and workflows" module in the course "Claude with Google Cloud's Vertex AI".